**We already have plenty of vulnerability scan data. What does Tenable Hexa AI do with it using Claude Mythos?**

Tenable Hexa AI uses Claude Mythos to apply adversarial reasoning against your vulnerability scan data. The goal, as described in the product's Claude Marketplace listing, is to discover vulnerability chains, meaning linked vulnerabilities, that are viable in your own environment. Each chain it discovers comes with two things: evidence, and a fix to break the chain. The listing files this capability under the heading "Apply frontier AI reasoning." Hexa AI is the agentic AI engine of the Tenable One Exposure Management Platform.